# How to Stream Claude's Text During a Tool Conversation in Go

A terminal program that offers Claude tools can print the reply as streaming events arrive. The Anthropic Go SDK supports this with `BetaToolRunnerStreaming`, part of the beta interface under `client.Beta.Messages`.

**1. Gather the tools.** Each one is a `BetaTool`, a definition bundled with its execution handler, made by the `toolrunner` package with `NewBetaToolFromJSONSchema` (recommended), `NewBetaToolFromBytes` or `NewBetaTool`. The code below assumes that `weatherTool` was built with one of them.

**2. Create the streaming runner** with `NewToolRunnerStreaming`:

```go
tools := []anthropic.BetaTool{weatherTool}

runner := client.Beta.Messages.NewToolRunnerStreaming(tools, anthropic.BetaToolRunnerParams{
	BetaMessageNewParams: anthropic.BetaMessageNewParams{
		Model:     anthropic.ModelClaudeSonnet5_6,
		MaxTokens: 1024,
		Messages: []anthropic.BetaMessageParam{
			anthropic.NewBetaUserMessage(anthropic.NewBetaTextBlock("What's the weather in Tokyo?")),
		},
	},
})
```

**3. Read events with two loops.** Ranging over `AllStreaming` yields event iterators, and ranging over each iterator yields an event and an error. Reaching the text takes two type switches: the event must be a `BetaRawContentBlockDeltaEvent`, and its `Delta` must be a `BetaTextDelta`.

```go
for eventsIterator := range runner.AllStreaming(ctx) {
	for event, err := range eventsIterator {
		if err != nil {
			log.Fatal(err)
		}
		switch e := event.AsAny().(type) {
		case anthropic.BetaRawContentBlockDeltaEvent:
			switch delta := e.Delta.AsAny().(type) {
			case anthropic.BetaTextDelta:
				fmt.Print(delta.Text)
			}
		}
	}
}
```

**4. Or advance step by step.** When the program should own the outer loop, replace `AllStreaming` with `NextStreaming` and use `IsCompleted` as the loop condition. The inner loop again receives an event and an error.

```go
for !runner.IsCompleted() {
	for event, err := range runner.NextStreaming(ctx) {
		// Handle streaming events...
	}
}
```

Steps 3 and 4 are alternatives, so a program picks one of them for a given run.